**Putting someone in charge of encryption key registrations**

Handing a colleague responsibility for the organization's encryption key registrations on Claude Models on Google Cloud (Anthropic managed) means granting Claude Admin (`roles/claude.admin`) if a predefined role is used, because User and Viewer leave this area out. Whatever that colleague does under `/v1/organizations/external_keys`, whether a lookup or a change, is recorded by Google Cloud in Admin Activity audit logs. The IAM permissions involved are `externalKeys.list`, `externalKeys.get`, `externalKeys.create`, `externalKeys.update` and `externalKeys.delete`.